Both failures seen on 2026-12-16 on the Claude API came on a thinking block from Claude Sonnet 5.5, in routes where each model had its own fixed prompt or tool set. The 400 arrived at the switch for Sonnet 5.5 to Claude Opus 5.5, and at the return for Opus 5.5 to Sonnet 5.5 and back. Those results were for the `"error"` value of `prefix_mismatch_behavior`; the `"drop_block"` value drops the other model's blocks and no others.